Whenever a reply comes back in the wrong shape, a TypeScript plant-identification app sends the bad reply back to Claude along with "try again". Claude Platform has a defined route for this rare case. On models later than Claude 5.5, a response that misses your schema can end with the stop reason `schema_enforcement_failed`. With the SDK's tool runner (beta), which executes tools and handles the request cycle, check the final message for that value. To retry, start a new runner without the failed turn.

```typescript
const start = () =>
  client.beta.messages.toolRunner({
    model: "claude-opus-5-6",
    max_tokens: 1024,
    tools: [lookupSpeciesTool],
    messages: [{ role: "user", content: "Which fern has silver fronds?" }]
  });

let finalMessage = await start();
if (finalMessage.stop_reason === "schema_enforcement_failed") {
  finalMessage = await start();
}
```

This version restarts from the original question. With a JSON output format, the runner can raise a parse error instead.